A ferry operator's Ruby codebase calls Claude from three places: timetable notices, weather-delay messages and menu translations. The team has just been given a Claude API key that isn't tied to any single workspace, and a developer adds the workspace's ID to the first call only, assuming that once is enough.

It isn't. With the Anthropic Ruby SDK, a key that isn't scoped to one workspace must name a workspace on each request. All three `create` calls need the `workspace_id:` argument, whose value begins with `wrkspc_`:

```ruby
message = client.messages.create(
  model: :"claude-opus-5-6",
  max_tokens: 16000,
  workspace_id: "wrkspc_...",
  messages: [{ role: "user", content: "Write a weather-delay notice." }]
)
```

Here `client` is an `Anthropic::Client`, and `"wrkspc_..."` stands for the real ID. The requirement concerns keys that lack a single-workspace scope.